Rafael produces short product videos, and he downloaded one his team made in Claude, hoping to recover the footage they had uploaded. In the data file he finds addresses and one tiny logo image, but not the clips themselves.

That matches how the export works. When the Compliance API's Download Code Artifact Content endpoint returns a ZIP archive (`multi_file_format=zip`) of a Claude Motion film (`claude_motion`) or a Claude Data dashboard (`claude_dashboards`), the Artifact's content sits in `files/_data.jsonl`, one JSON object per line. Uploaded files are omitted from that file. A record may still hold an uploaded file's address, or a small image, font or sound, which explains the logo.

For a film, `files/_data.jsonl` gives Rafael the code, the text, editors' changes and a list of the media files, so he should not treat it as a copy of the uploads.